`search-strategies.md` is a reference file of the cowork-plugin-customizer skill, which belongs to the cowork-plugin-management plugin in Anthropic's knowledge-work-plugins repository on GitHub. Its title is "Knowledge MCP Search Strategies", and it holds query patterns for gathering organizational context during plugin customization. The file's path in the repository is:

```
cowork-plugin-management/skills/cowork-plugin-customizer/references/search-strategies.md
```